The advisor tool (a Claude API beta that lets a cheaper driver model consult a stronger one) gave mixed results in the ten-claim insurance eval of the Claude Cookbook cost optimization guide (August 9, 2026). With an Opus advisor, a Haiku 4.5 driver improved from 7/10 and 4/10 to 9/10 and 7/10, but its cost per task climbed from about $0.02 to between about $0.10 and $0.13. A Sonnet driver at low effort scored 8/10 in both trials with the same advisor, no better than it had done alone.